**What identifies the batch when deleting a Message Batch?**

*Delete a Message Batch, Claude API. Where does the batch ID go?*

It goes in the URL path. The endpoint has a single path parameter, `message_batch_id`, which is a string holding the ID of the Message Batch you want to remove:

```
DELETE /v1/messages/batches/{message_batch_id}
```

With a batch whose ID is `msgbatch_013Zva2CMHLNnXjNJJKqJ2EF`, the path becomes:

```
/v1/messages/batches/msgbatch_013Zva2CMHLNnXjNJJKqJ2EF
```

Check that the batch you name has finished processing, since only finished batches can be deleted. A batch that is in progress has to be cancelled first.